**Unrecognized model IDs in the Anthropic Messages format**

The Anthropic Messages format, which a developer selects by setting `ANTHROPIC_BASE_URL` to an LLM gateway, doesn't narrow requests for a model ID that Claude Code fails to recognize, such as a gateway alias. Claude Code sends everything current Claude models accept on the Claude API. Adaptive reasoning, effort, and context management are all part of that. If the gateway's upstream is Amazon Bedrock or Google Cloud's Agent Platform, the upstream can reject these fields.